`thinking={"type": "adaptive"}` asks the Claude API for adaptive thinking, the recommended form of extended thinking on Fable / Mythos 5/5.1/5.2, Opus 4.6+ and Sonnet 4.6+. Claude Haiku 5.5 offers no other thinking mode and has it on by default. Older Claude models take a different shape, `thinking: {type: "enabled", budget_tokens: N}`, where `N` is 1024 or more and smaller than `max_tokens`.

```python
# Anthropic Python SDK
response = client.messages.create(
    model="claude-opus-5-6",
    max_tokens=16000,
    thinking={"type": "adaptive"},
    messages=[{"role": "user", "content": "What is 27 * 453?"}]
)
```